`createRenderer()` is the entry point among the key APIs for self-rendered video in the Zoom Meeting SDK for Windows, as listed in the Zoom plugin's Meeting SDK (Windows) skill. It creates a renderer for one participant. `setRawDataResolution()` sets quality, `subscribe(userId)` binds the renderer to a participant, and two delegate callbacks report frames and status changes. Frames do not flow until `StartRawRecording()` has been called.

```
createRenderer()
IZoomSDKRenderer::setRawDataResolution()
IZoomSDKRenderer::subscribe(userId)
IZoomSDKRendererDelegate::onRawDataFrameReceived(YUVRawDataI420*)
IZoomSDKRendererDelegate::onRawDataStatusChanged(RawDataStatus)
IMeetingRecordingController::StartRawRecording()
```